**`processing`, `completed`, and `errored`: plugin scan states**

`processing`, `completed`, and `errored` are the values of `content_scan.status` in the Claude Enterprise Plugins API. They mean, in order, that the scan is running, that it is done, and that no result can be reported. On a plugin object, `content_scan` covers the served version (the one members get) and is `null` if that version was never scanned. For a version with several scans, the API picks the newest completed one when there is one, regardless of a later scan that is `processing` or `errored`.